A school's systems administrator runs a timetable service on an internal machine that speaks only unencrypted HTTP. Staff developers complain that Claude Code won't finish signing in and reports "Refusing to send credentials to non-https token endpoint".

The service is an MCP server using OAuth. On the v2 MCP runtime, Claude Code by default sends token requests only to a token endpoint served over HTTPS or at `localhost`, `*.localhost`, `127.0.0.1`, or `::1`.

The preferred fix is to serve the token endpoint over HTTPS. One way has two parts: put the server behind a reverse proxy or tunnel that terminates TLS, meaning it handles the encryption, and configure the server to advertise the `https://` address.

Starting Claude Code with `MCP_SDK_GENERATION=v1` also allows a connection, but credentials can then cross the network unencrypted and sign-ins to any server can continue past the issuer check.